**Decision guide: should a failed Plugins API upload be sent again?**

Create a plugin and Create a version are the upload operations of the Claude Platform Plugins API. No endpoint of this API accepts an `Idempotency-Key`, so a repeated upload can store the same files twice, and a single version cannot be deleted afterward. Decide from the response whether the upload was stored before resending it.

**Nothing was stored**
* `400`, `401`, `403` or `413`: fix the cause.
* `429`: wait for the time in `retry-after`, then resend.

**Almost never stored**
* `409`: for `plugin_name_taken`, first check whether an earlier attempt of your own made the plugin. For other conflicts, follow the endpoint's failure table.
* `404`: check the IDs you sent and the other causes of a `404`. When none fits, handle the response as a `5xx`.

**Stored**
* `503` with `error_code: "registration_pending"`: the files are on the server, but registration of the version's skills with claude.ai is unfinished. Run the registration again.

**Possibly stored**
* Any other `5xx`, or no response at all: find out what was stored first.

These verdicts describe one request. With default settings, the SDK and the `ant` CLI resend failed requests by themselves, so a single call can send the upload up to three times. Your code sees only the final response, and an earlier attempt might have stored the upload even when that response says nothing was stored. When the final response is a `429`, or a `409` without an `error_code`, check for a stored upload before sending again.

Those checks are read requests. The API key therefore needs a read scope in addition to `write:plugins`.